**Does the backup model inherit the first Claude model's thinking after a refusal?**

Usually not. On the Claude API, a refusal occurs when a safety classifier declines a request and the response ends with `stop_reason` set to `refusal`. Fallback then sends the same request to another model. That fallback model usually can't read the first model's thinking, which is the reasoning the first model did earlier.

Plan for the handoff with that limit in mind. If your conversation or agent loop depends on reasoning the first model built up, don't assume the second model can see it. The answer comes from the fallback model, which has its own safeguards and might be less capable than the model you first called.